The dcf-model skill, which ships in the model-builder plugin of Anthropic's financial-services GitHub repository, starts its revenue projections from the latest actual revenue, either the last twelve months (LTM) or the most recent fiscal year. A growth rate is then applied for each projection year, and the discounted cash flow model displays both the dollar amounts and a calculated growth percentage. The skill gives two formulas:

```
Revenue(Year N) = Revenue(Year N-1) × (1 + Growth Rate)
Growth %(Year N) = Revenue(Year N) / Revenue(Year N-1) - 1
```